**Pinning a federation rule to your own tenant**

A subject prefix like `repo:YOUR_ORG/...` ties a Claude API federation rule to one tenant of an issuer that is shared. Matching on an identity-bearing claim does the same, as does a CEL condition that refers to such a claim, with `claims.repository_owner` being one example. Using at least one of these is mandatory when the rule's issuer is GitHub Actions, GitLab, Buildkite, Terraform Cloud or Google. This is the tenant identity constraint that the beta Create Federation Rule endpoint places on well-known shared issuers.